An IT administrator at a publishing house is about to bring three editors into the company's Claude Console organization. Her plan is to send the invitations today and think about each person's level of access after they accept.

The Claude Console asks for that decision earlier. The role for new users is part of the invitation: on the Members page (platform.claude.com/settings/members), an Admin clicks "+ Invite," enters the email addresses, selects the role for the new users from a drop-down, and only then clicks "Send Invites." She should therefore settle on the editors' role before opening the form. The Claude Help Center article "Claude Console roles and permissions" covers the roles. She also needs to be logged in as an organization Admin, because only Admins can manage Console members and invitations.